**The output looks a little different every run**

Hannah automates invoices for a veterinary clinic group. She asks Claude to write fresh code each time to lay out the file, and now and then a run has a bug or formats things differently from the last batch.

Claude Skills fit this problem. A Skill is a package of instructions, executable code and resources, and Skills include proven, pre-tested helper scripts that Claude can use immediately. Claude runs that existing, working code instead of generating code from scratch.

The gains are practical: time saved, fewer errors and more consistent results from one run to the next. For file generation she can start with Anthropic-managed Skills, the pre-built ones Anthropic maintains, such as `pdf` or `xlsx`. She must also enable the code execution tool, because Skills require it.